**Planning scopes for a new Compliance Access Key. What does each combination get me from the Compliance API's Security posture endpoint?**

The scopes decide whether the call works and whether `attested_by`, the object that identifies who attested to a control, is filled.

- `read:org_audit`: the call is allowed and `attested_by` can be filled.
- `read:compliance_org_data` together with `read:compliance_user_data`: the same.
- `read:compliance_org_data` without the other two: the call is allowed, but `comments_status` is `not_permitted`, and every `comment` and every `attested_by` is `null`.
- `read:compliance_user_data` alone: refused with a 403.

Even with the right scopes, `attested_by` is `null` if that person's account is deleted or being deleted, or if the endpoint does not return who attested for the organization. No scope brings back comments; the endpoint returns none.